Removing a batch of chats does not require opening each one on Claude's consumer plans, such as Free, Pro and Max. In the Recents list, reached through "View all" after hovering over the window's left side, a selection box shows up when the pointer rests on a conversation. The user checks that box for every conversation that should go, then finishes by clicking the button labeled "Delete Selected".